Manually entered gateway tokens, meaning LLM gateway tokens typed into the UI of a Claude Office add-in (Excel, PowerPoint, Word, Outlook), do not refresh automatically. When one rotates, the user has to sign out and sign in again with the new token. Signing out deletes saved Claude for Outlook conversations. A bootstrap endpoint, which supplies gateway configuration to the add-in, keeps the token current so that users don't have to sign out.